**`task_budget.remaining` and prompt caching**

`task_budget.remaining` is the optional field that carries a budget remainder over from a prior request in Claude's task budgets feature (Messages API, beta header `task-budgets-2026-03-13`, supported models). Decrementing it client-side on every follow-up request invalidates any prompt cache prefix that contains the value. The countdown marker showing Claude its remaining tokens is injected server-side on each request and does not match across requests. To preserve caching, set the budget once on the initial request and let Claude self-regulate against that server-side countdown.